**My GA4 channel, campaign and source/medium totals never line up across acquisition reports. Does the Automations.app plugin for Claude have anything for that?**

It has a skill aimed at this problem: ga4-acquisition-scope-bridge, part of GA4 Skills by Automations.app on the Claude marketplace. The skill reconciles Google Analytics 4 (GA4) acquisition reports across three kinds of attribution dimension: first-user, session and event. It also diagnoses why source/medium, campaign and channel totals answer different questions. Like the rest of the plugin, ga4-acquisition-scope-bridge is described by Automations.app as read-only, and it is independent work that Google did not create or endorse.